**Request-scoped communication instead of a persistent connection**

Supporting server requests at arbitrary moments forces a Model Context Protocol (MCP) transport to keep a persistent server-to-client connection. Two-way communication scoped to a single client request is enough when sampling, elicitation and roots requests always accompany such a request. This simplification was one of the benefits that SEP-2260, created 2026-02-16, cited for its request-association rule.